`email` is a filter accepted by the Claude Admin API's member list, `GET /v1/organizations/users`, and it narrows the results to a particular person in a Claude Enterprise organization. Letter case is ignored during the comparison. Common variants of one address also count as a match: a search for `jane+hiring@example.com` finds the member registered as `jane@example.com`. The call requires the `read:members` scope on the Enterprise Admin API key. With the Anthropic Python SDK, the filter is a keyword argument:

```python
import anthropic

client = anthropic.Anthropic()

users = client.organization.users.list(email="jane@example.com")

for user in users:
    print(f"{user.id}: {user.email} ({user.role})")
```